**`request_id` identifies a frame, not a file (Inference hooks)**

`request_id` is separate for every file frame, and every frame gets its own verdict, even when several concern one file. A document that a member attaches in a chat or a project can generate two frames with nothing linking them, and uploading it again generates another. Frame counts are therefore not file counts. An AI security server should rest each verdict solely on what the frame holds, which gives the same file the same answer. Inference hooks require Claude Enterprise, and file checks are in beta.